**Porting Claude Tag repo management from Python to Java and C#. What are the repository field names in each language?**

A Claude Tag Bundle has two repository lists, one granting write access and one that is read-only. Their names vary by SDK language:

- **Write access list:** `repositories`, spelled `Repositories` in C# and Go.
- **Read-only list:** `read_only_repositories`, spelled `readOnlyRepositories` in Java and PHP and `ReadOnlyRepositories` in C# and Go.

For your port, Java uses `repositories` and `readOnlyRepositories`, while C# uses `Repositories` and `ReadOnlyRepositories`. Note that the unqualified name is the write access list rather than a combined list of all repositories. The Claude Tag API is in beta and available to Claude Enterprise organizations only.